A newsroom tool needs an editor agent that can call a research agent, a headline writer and, on busy days, duplicates of itself. The developer plans to save a second copy of the editor just to have an ID to list.

That copy is unnecessary in Claude Managed Agents (beta). Each entry in a coordinator's roster, the `subagents.predefined_agents` list inside a `multiagent_20261001` block, takes one of three forms. A bare ID string such as `"agent_abc123"` names a stored agent. An agent reference has the shape `{type: "agent", id, version?}`, with `version` optional. The entry `{type: "self"}` lets the coordinator spawn copies of itself, and a roster holds at most one such entry. The forms can be mixed, as in this Python fragment:

```python
"predefined_agents": [
    researcher.id,
    {"type": "agent", "id": headline_writer.id, "version": 4},
    {"type": "self"},
]
```

Here `researcher` and `headline_writer` are agents created earlier.